`session.thread_created` announces a new multiagent thread in a Claude Managed Agents session (webhooks in beta). Such a thread opens when an additional agent, called by the agent the session runs, begins work, or when the session's advisor is consulted. Its sibling `session.thread_idled` means an agent in a multiagent interaction is waiting for input. Each thread of a workflow run triggers these two events as well, along with `session.thread_terminated`.